**What is a `chan_` ID doing in my project column? I half suspect it's a chat channel that slipped in.**

It's a project. In a Usage and Cost Analytics API report grouped by claude.ai project (a beta feature for Claude Enterprise organizations with access to project tags), the `chan_` prefix identifies a project in the new projects experience. Look up its name with Get Project Usage in the Claude Enterprise Analytics API, using the Analytics API key that you used for the report. Two cautions apply. Get Project Usage can return a project that has no name. And a project that was upgraded to the new projects experience can appear under two IDs, which means a single project can occupy two rows of the report.